**What do typical values look like on a Managed Agents thread?**

*I'd like to build a realistic test fixture for a session thread from the Claude API. What do the IDs and status look like, and can anything be null?*

Here are those fields from the example response of the beta Get Session Thread endpoint, with the other keys removed:

```json
{
  "id": "sthr_011CZkZVWa6oJjw1rgXZpnBt",
  "archived_at": null,
  "parent_thread_id": null,
  "session_id": "sesn_011CZkZAtmR3yMPDzynEDxu7",
  "status": "idle",
  "type": "session_thread",
  "workflow_run_id": null
}
```

In this sample the thread's ID begins with `sthr_` and the session's ID with `sesn_`, which makes them easy to tell apart. The `type` is `session_thread` and the `status` is `idle`. Three fields are `null` here: `archived_at`, `parent_thread_id` and `workflow_run_id`, so your fixture and parser should allow for that.